Having run `/login` at some point is not enough for Claude Code to fetch MCP servers from your claude.ai account, because another authentication method may be the active one. That is the case when Amazon Bedrock, Google Cloud's Agent Platform, or another third-party provider is in use; when `apiKeyHelper`, `ANTHROPIC_AUTH_TOKEN`, or `ANTHROPIC_API_KEY` is active; when an active Anthropic profile, the federation variables, or `ANTHROPIC_PROFILE` provides the credential; and when a `claude setup-token` token sits in `CLAUDE_CODE_OAUTH_TOKEN`. Each of these keeps claude.ai connectors from loading.